`error.details.error_code` is the location of the error code in a Claude API error response, though some errors have no code. In the latest Python SDK, `anthropic.APIStatusError` maps it to `e.error_code`. The enclosing `error.details` object, if any, is `e.details`, the HTTP status is `e.status_code`, and `error.type` is `e.type`.

```python
client = anthropic.Anthropic()

try:
    client.messages.create(
        model="claude-opus-5-6",
        max_tokens=1024,
        messages=[{"role": "user", "content": "Hello, Claude"}],
    )
except anthropic.APIStatusError as e:
    print(e.status_code)  # HTTP status
    print(e.type)  # error.type
    print(e.error_code)  # error.details.error_code if any
    print(e.details)  # error.details if any
```